Zero data retention, or ZDR, is unavailable for Claude Managed Agents (beta), and that includes the agent toolset, the built-in tools such as `bash` and `write` that Claude uses within a session. The rule has one exception: self-hosted Managed Agents under Legacy ZDR. Both parts of that phrase belong to the exception, so self-hosting counts only when it is under Legacy ZDR.